**Simple classification calls on Claude Opus 5.5: can I skip thinking?**

*These prompts just sort tickets into categories. I figured I'd send `disabled` for thinking, or drop the parameter altogether. Which one works?*

Neither turns it off. Claude Opus 5.5, Claude Opus 5.6 and Claude Sonnet 5.6 accept adaptive thinking and no other setting. Sending `disabled` to the Claude API for any of these three models produces a 400 error. Dropping the `thinking` parameter makes a valid request, but adaptive thinking is what Opus 5+ and Sonnet 5+ use when the parameter is absent, so it stays on. A token budget is no workaround either, because `budget_tokens` also returns a 400 on the same three models. Your valid options are to omit `thinking` or to pass `thinking: {type: "adaptive"}`, and both give adaptive thinking.